**Action logging and traceability compared**

Anthropic's guide "Zero Trust for AI agents" treats action logging and traceability as two related capabilities. Logs capture individual actions. Traceability connects those actions into complete sequences, so that each agent decision links back to the event that triggered it, and this enables root cause analysis and accountability. The two also look at different things. Auditing captures events on the systems and services that agents interact with, whereas traceability gives insight into the agent's own actions, including internal actions, tool calls and sub-agent spawns.

*How logging matures.* Foundation logging is a comprehensive timestamped record of all tool invocations, data access and external communications. Entries include agent identity, action details and request context, and they are retained according to regulatory requirements. The Enterprise tier makes this record an immutable audit trail that prevents unauthorized changes. Logs are written to append-only storage, verified cryptographically for integrity and replicated so that tampering at a single point is prevented.

*How traceability matures.* Foundation traceability generates a unique identifier for each user request, propagates that request ID through every resulting agent action and lets logs be filtered by request chain. Enterprise traceability extends to distributed tracing across multi-agent workflows, using OpenTelemetry or similar standards. It captures timing and dependency information and visualizes request flows across agent boundaries. The Advanced tier calls for full provenance chains from input to output, which record the complete decision history, including retrieved context, tool outputs and reasoning steps. These chains allow agent decisions to be replayed for audit and support regulatory requirements for algorithmic explainability.